Helen manages a school scheduling product and has to tell the company that the mobile redesign is being delayed in favor of a reporting tool. She has a blank email open and no idea what order to say things in.

The roadmap-update skill in Anthropic's product-management plugin gives five steps for communicating a roadmap change:

1. **Acknowledge the change**: be direct about what is changing and why.
2. **Explain the reason**: name the new information that drove the decision.
3. **Show the tradeoff**: say what was deprioritized to make room, or what is slipping.
4. **Show the new plan**: share the updated roadmap with the changes reflected.
5. **Acknowledge impact**: say who is affected and how.

Following that order, Helen states the swap, cites what prompted it, names the redesign as the item that slips, attaches the revised roadmap and closes with the people affected.